**So how did Claude Opus 5.5 do on Optiver's market-data evaluation, and did it fall for the timestamp rounding?**

It ranked first of the eight models Optiver tested, and it caught the rounding. The trading firm's evaluation asks models which trade messages from several data feeds are worth combining, and converting the nanosecond timestamps to floating-point types rounds them into a false timing pattern. Claude Opus 5.5 noticed that its first calculation produced an unusually regular pattern, went back to the original timestamps, found the rounding, and reran the comparison at full precision. It earned 96.3% of available marks, against 93.2% for Claude Opus 5, and used 39% fewer output tokens.